Statement Auditor, whose slug is `statement-auditor`, is a Claude Managed Agent template in Anthropic's GitHub repository anthropics/financial-services. Its job is to audit LP (limited partner) statements that have already been generated, and it does this before those statements are distributed. The template sits under the repository's `managed-agent-cookbooks` directory, among the deploy manifests meant for a platform team to run behind its own workflow engine.